**Q: I work in finance and I keep getting Claude Cowork to do the same analysis again and again. Where does making that repeatable fit in Anthropic's adoption ladder?**

That is Level 2 of Anthropic's five-level maturity model for Claude Cowork: turning the task into a skill. A skill here is one markdown file that runs the same task the same way every time. Anthropic's guide "Deploying Claude across your organization" illustrates the level with a finance case, a `/variance-analysis` skill that knows your tables, your thresholds and your CFO's preferred format. Level 2 sits above Level 1, where Claude builds something new from your files and tools, and below Level 3, where skills are bundled and scheduled.